**Avoiding a leftover local transcript on fresh sessions**

A new Claude Agent SDK session leaves a local transcript behind even when a `SessionStore` mirrors it to external storage, whereas a run resumed from the store removes its own local copy with no extra setup. To avoid the leftover file, point the run at a new, private temp directory through the `CLAUDE_CONFIG_DIR` variable in `options.env`. TypeScript callers must include `process.env` too, since `env` replaces the subprocess environment. A claude.ai login or user-level `apiKeyHelper` then needs a token, an API key, or copied config files.

```typescript
query({
  prompt: "Hello!",
  options: {
    sessionStore: store,
    env: { ...process.env, CLAUDE_CONFIG_DIR: privateTempDir },
  },
});
```